The Telegram plugin for Claude Code, published in the anthropics/claude-plugins-official repository, connects a Telegram bot to a Claude Code session and puts an access model in front of inbound messages. That model decides which senders get through. It exists because a Telegram bot is publicly addressable: anyone who finds the bot's username can send it a direct message (DM), and with no gate in place those messages would flow straight into the assistant session.